**Q: How does a FHIR server describe which resources, operations and searches it offers?**

It returns a CapabilityStatement from the `/metadata` endpoint, according to the resource examples reference in the `fhir-developer` skill of Anthropic's Claude for Healthcare plugin. The sample there sets `kind` to `instance`, `fhirVersion` to `4.0.1` and `format` to `["json"]`. Its `rest` entry has `mode` `server` and lists a Patient resource with the `interaction` codes `read`, `create`, `update`, `delete` and `search-type`. Three `searchParam` entries follow: `name` as string, `identifier` as token and `birthdate` as date.

```json
"resource": [{
  "type": "Patient",
  "interaction": [{"code": "read"}, {"code": "create"}, {"code": "update"}, {"code": "delete"}, {"code": "search-type"}],
  "searchParam": [
    {"name": "name", "type": "string"},
    {"name": "identifier", "type": "token"},
    {"name": "birthdate", "type": "date"}
  ]
}]
```